Rotating a token is routine work for the engineer behind a dog-grooming booking agent, but he does it by destroying the stored credential and building it again, because he knows no other way to get the new token to Claude Platform.

The Anthropic Terraform provider (in beta) has a direct mechanism. The token of an `anthropic_beta_vault_credential` goes in `token_wo`, a write-only argument, meaning that Terraform sends it to the API and keeps no copy in state or plans. Every write-only argument comes with a partner whose name ends in `_wo_version`. For `token_wo`, the partner is `token_wo_version`.

To rotate, he supplies the new token to `token_wo`, changes `token_wo_version`, and applies. The changed version argument is what causes the new value to be sent. Terraform can't detect a change to the write-only value by itself.